**Availability checklist before depending on Claude token counting**

Token counting returns the number of input tokens in a Claude message before the message is sent. On the Claude API it is the `messages/count_tokens` method. Work through these four checks when adding it to an application.

**1. Is the platform covered?** The feature is stable on each of the following:

- Claude API
- Amazon Bedrock
- Amazon Bedrock (bedrock-runtime), where access goes through Amazon Bedrock's `CountTokens` API
- Claude Platform on AWS
- Claude Models on Google Cloud, Anthropic managed
- Claude Models on Google Cloud, Google managed
- Microsoft Foundry

**2. Is the model covered?** All active models support counting on the Claude API. That spans recent IDs such as `claude-fable-5-2`, `claude-mythos-5-2`, `claude-opus-5-6`, `claude-sonnet-5-6` and `claude-haiku-5-5`, as well as `claude-mythos-preview`, `claude-opus-4-8`, `claude-sonnet-4-6`, `claude-haiku-4-5-20251001` and `claude-opus-4-5-20251101`, and the list has further entries.

**3. Were existing counts taken on the right model?** Support across models does not make counts interchangeable. A newer tokenizer serves Claude 4.7 and later models and Claude Mythos Preview, and it produces about 30 percent more tokens from a given text than earlier models do, with the precise gap depending on content and workload shape. A figure recorded on `claude-sonnet-4-6` is therefore unsuitable for `claude-opus-4-8`. Run the count again with the model planned for production.

**4. What are the feature's status and data retention terms?** Token counting is marked stable. It is eligible for zero data retention (ZDR), although restrictions apply to Covered Models.